"Manage SCIM" is the control that lets a Claude or Claude Console administrator check which users are synced from the Identity Provider (IdP). Clicking it and viewing the Directory shows the synced users, and the users in that Directory will be provisioned to Claude or Console. The control sits next to SCIM directory sync in the User provisioning section of the settings. SCIM provisioning is offered to Enterprise and Console organizations, not to Team plans.